**Q: "Does this prove RH?" Why is that in an olympiad solver?**

That question is a test for proofs that establish too much. The math-olympiad skill, part of Anthropic's anthropics/claude-plugins-official repository, includes "Does this prove RH?" among its "five things that change outcomes". RH stands for the Riemann Hypothesis. The check takes the theorem that a solution claims to prove and specializes it to the zeta function ζ. If that specialization turns out to be a famous open problem, the skill concludes that the proof has a gap.

Of its warning signs, the skill singles this one out with the words "Most reliable red flag."